**Looking up one entry in a long product catalog**

To answer a question about one item, a Claude API shopping assistant does not need the full catalog in its context. Placing the whole document inline adds input, and uncached input slows the first token on each call that sends it. The fix is a tool whose result holds just the relevant page or fields. Measure it with an eval on real tasks, since the model may now take several turns to fetch material that used to be in front of it.